Fetching the file again for every customer you check is unnecessary, because one copy per version serves them all. It can also hit the cap: past five downloads in a minute for your organization, you receive a 429 error and should wait 60 seconds. If API access isn't an option, your account team can send the file, and you should request its version ID too. Cloud platform users make the calls from their Claude API organization, since these beta (`platform-efs-attestation-2026-11-05`) requests for Anthropic's zero data retention (ZDR) eligibility list work nowhere else.